# Troubleshooting a Zoom Meeting SDK for Linux Transcription Bot

The Linux transcription bot guide in the partner-built Zoom plugin (anthropics/knowledge-work-plugins on GitHub) documents three common failures of a bot built on the Zoom Meeting SDK for Linux. Each one has a recognizable symptom and a stated fix.

**Symptom: `onMeetingStatusChanged()` is never called after `Join()`.** SDK callbacks depend on a GLib main loop. The guide's fix is to create one and run it; the run call blocks until quit.

```cpp
#include <glib.h>

GMainLoop* loop = g_main_loop_new(NULL, FALSE);
g_main_loop_run(loop);  // Blocks until quit
```

**Symptom: `CanStartRawRecording()` returns `SDKERR_NO_PERMISSION`.** Raw recording permission has been denied. The guide offers three alternatives, and one of them is enough: the bot is host or co-host, the bot uses a recording token from the Zoom REST API (the meetingLocalRecordingJoinToken operation), or the host grants recording permission manually.

**Symptom: the audio subscription succeeds in Docker, yet no audio callbacks arrive.** The guide says to create the file `~/.config/zoomus.conf`:

```bash
mkdir -p ~/.config
echo "[General]\nsystem.audio.type=default" > ~/.config/zoomus.conf
```

The intended content is a `[General]` section holding `system.audio.type=default`. For Docker or other headless environments, the guide also calls for PulseAudio to be set up for audio access.

Two more rules from the guide's key takeaways concern raw audio and are worth checking in the same pass. The bot should call `StartRawRecording()` first and subscribe to audio afterward. Raw data should use heap memory mode, selected with the value `ZoomSDKRawDataMemoryModeHeap`.